An assistant principal is reviewing AI training options before recommending one at a staff meeting. She knows the first question from her veteran teachers will be who made it, and whether an education organization had any hand in it.

For the Claude Academy course "AI Fluency for pK–12 educators," she has a direct answer: it was created in partnership with Teach For America. The course helps pK-12 educators build practical AI fluency through the 4D Framework, with the goal of supporting student learning while staying true to their mission and values. When she presents it, she can name Teach For America as the partner and point staff to the Claude for K-12 collection on Claude Academy, where the course is listed.